Managed Agents, in beta on the Claude API and Claude Platform on AWS, has refusal behavior that is always on. A refusal occurs when a safety classifier stops a response for a possible policy violation. The refused turn ends at that point, and the session goes idle. A `session.status_idle` event in the session's stream signals the change. To confirm that the turn was refused, code inspects both `stop_reason.type` and `stop_details.type` on that event and looks for `"refusal"` in either.